# Launch checklist for an endpoint that watches keys and buckets

Before depending on an organization webhook endpoint (beta, Claude API) for `external_key` events about customer-managed encryption keys (CMEK) and `external_storage` events about customer-owned storage buckets, work through these items.

**Dependencies**

- [ ] Find out whether your default workspace's encryption key encrypts this endpoint's name, description or signing secret. If it does and that key fails, the endpoint might receive nothing at all until the key works again. Even the `external_key.failed` event for that very key might be lost.

**Independent signals**

- [ ] Alerts exist on all three Messages API key errors: `cmek_key_disabled`, `cmek_key_network_blocked` and `cmek_key_unreachable`.
- [ ] A scheduled job catches up on missed events at a regular interval.

**Handler tolerance**

- [ ] A second consecutive `external_key.failed` is accepted without an error.
- [ ] An `external_key.recovered` with no earlier failure on record is accepted too. Both sequences happen because either event can go missing.
- [ ] The timestamp parser handles fractional seconds, such as `2026-12-02T06:41:19.305127Z`.

**Bucket coverage**

- [ ] Each bucket is classified. Anthropic's daily check includes those that a workspace uses for Sealed Safety Data and those in the `draining` status, which workspaces no longer use.
- [ ] Any bucket receiving only Transcripts and Safety Cases is marked as one where these events can't be relied on.

**Alert text for storage events**

- [ ] The bucket is identified from `data.id`, which begins with `estrg_`.
- [ ] The template has no slots for a failure cause or affected workspaces drawn from the payload, which carries neither.
- [ ] `created_at` is labeled as the first send attempt and not as the time of the check.